Searching the Claude Console for the word "Developer" turns up nothing useful for an engineer building a homework-feedback service. His teammate told him to create "the developer kind" of secret so that their server, which has no identity provider issuing signed tokens, can upload worksheets and get Claude's comments.

The teammate meant a Developer API key, and the Console uses a shorter label. It calls this credential an "API key" and lists these keys on its **API keys** page.

A Developer API key works with the APIs that call Claude, such as Messages, Files, and Managed Agents, which covers both the uploads and the feedback. It comes in types, such as personal keys and service account keys; a service account is a named identity in the organization that isn't a person. The server sends the key with each request.